After a Slack channel is set up with instructions alone, its response shows `null` for `enabled`, `model`, `environment_id`, `guest_policy`, and `reply_mode`, and a value only for `instructions`. Inherited values are absent because the object holding these fields, `settings`, covers just what the channel stores. A second object, `sources`, gives the originating level of each stored value. Workspace objects have the same six fields in the Claude Tag API (beta, Claude Enterprise only), which manages Claude in Slack.